Writing tests for a florist's delivery planner, a developer needs a realistic picture of what a dead login looks like before one occurs in production.

In Claude Managed Agents (beta), validating an `mcp_oauth` vault credential (a user's stored OAuth token) returns a `vault_credential_validation` object. This excerpt of an example response shows a failure:

```json
{
  "type": "vault_credential_validation",
  "has_refresh_token": false,
  "status": "invalid",
  "mcp_probe": {
    "method": "initialize",
    "http_response": {
      "status_code": 401,
      "content_type": "application/json",
      "body": "{\"error\":\"invalid_token\"}",
      "body_truncated": false
    }
  },
  "refresh": {
    "status": "no_refresh_token",
    "http_response": null
  }
}
```

`mcp_probe` reports the MCP handshake step that failed. Here `initialize` received a 401 with the JSON body `{"error":"invalid_token"}`, and `body_truncated` is `false`. The `refresh` block reports the refresh outcome, `no_refresh_token`, which agrees with `has_refresh_token: false`. Since `status` is `invalid`, the test should expect the planner to prompt that user to re-authorize.